Copies in the Compliance API Activity Feed are not backfilled. A copy is the extra entry recorded for a linked organization when a sign-in, sign-out, or certain setting change is recorded once for the parent organization. Activities from before December 2026 have no such entries, so a key restricted to one organization finds no copies for that earlier period.